**Porting our Claude Tag API tooling from raw HTTP to Go, and a teammate uses Java. Are the Bundle repository fields spelled the same everywhere?**

They aren't. The Claude Tag API (beta, for Claude Enterprise organizations) calls a Bundle's write access list `repositories` and its read-only list `read_only_repositories`, but some SDKs rename them:

| API name | C# and Go | Java and PHP |
|---|---|---|
| `repositories` (write access) | `Repositories` | `repositories` |
| `read_only_repositories` | `ReadOnlyRepositories` | `readOnlyRepositories` |

So in Go you set `Repositories` and `ReadOnlyRepositories`, while your Java teammate uses `readOnlyRepositories` for the read-only list. Keep the mapping in mind when you read errors such as `repository_read_only` or `repository_writable`: their messages tell you to send `read_only_repositories` or `repositories` too, and you translate that to your SDK's spelling.